Developers on a native Windows host cannot use Claude Code's built-in sandboxed Bash tool directly, because native Windows is unsupported. Two routes give them isolation anyway. To restrict the whole Claude Code process, including file tools, MCP servers, and hooks, they can use a container, which requires Docker, or a VM, which does not. To restrict just shell commands, they can run the Bash sandbox inside WSL2.